**Controlling timeouts and re-authentication for Claude users**

An administrator on Claude Enterprise may want users' sessions to time out, may want users to authenticate again, or may need to set policies for how sessions are managed. All three needs are handled in one area of configuration within identity and access management. In Claude Enterprise, that area is called session security settings.